# Exercise with answers: follow one script from pause to restore

A developer uses programmatic tool calling on the Claude API, which lets Claude call client tools from Python in a code execution container. The model is `claude-opus-5-6`, the tool version is `code_execution_20260120`, and the request asks for the top five customers by revenue. The response includes this code:

```python
import json

rows = json.loads(await query_database({'sql': '<sql>'}))
top_customers = sorted(rows, key=lambda x: x['revenue'], reverse=True)[:5]
print(f'Top 5 customers: {top_customers}')
```

**Question 1. Where in the response does this code appear?**
It is the `input.code` value of a `server_tool_use` block named `code_execution`.

**Question 2. At which line did execution stop, and how can the client tell?**
It stopped at `await query_database(...)`. The response has `stop_reason: "tool_use"`, a `tool_use` block for `query_database` whose `caller.tool_id` points to the `id` of the `server_tool_use` block, and a `container` object with `id` and `expires_at`.

**Question 3. What does the script do with the result?**
It awaited the tool as a function taking a dict of arguments. It parses the returned text with `json.loads`, sorts by `revenue` in descending order, and prints only the first five rows.

**Question 4. The task finishes, and ten days after the container was created the developer sends a request with its ID. What happens?**
The container is restored. It was checkpointed after about 5 minutes of inactivity, and day ten is inside the window: containers expire 30 days after creation.

**Question 5. Could `expires_at` have answered question 4?**
No. It is a shorter rolling value that doesn't report the 30-day limit, so the developer has to count from the creation date. On day 31 the container has expired.